Model Garden is where a platform enables the Claude models that it plans to use once its project is enrolled in Enterprise Frontier Safeguards (EFS, in beta) on Claude Models on Google Cloud (Google managed). This step waits until the Anthropic account team confirms that Google has enrolled the project. At that point the platform also turns on the `aiplatform.googleapis.com` service for the project. With the service on and the models enabled, it holds off for 15 minutes before sending any requests.